**Migration guide: retiring hand-moved cache markers in a Python chat service**

Many chat services built on the Claude Messages API contain a helper that removes `cache_control` from the previous turn and attaches it to the newest one. Automatic caching makes that helper unnecessary. One `cache_control` field at the top level of the request tells the system to put the cache breakpoint, the point up to which the prompt is cached, on the last cacheable block.

**Step 1: check the platform.** Automatic caching works on every platform except Amazon Bedrock (`bedrock-runtime`). A top-level `cache_control` field gets a 400 error there, so traffic on that platform must keep its explicit block-level breakpoints.

**Step 2: add the argument.** In the Python SDK it sits beside `model` and `max_tokens`:

```python
client = anthropic.Anthropic()

response = client.messages.create(
    model="claude-opus-5-6",
    max_tokens=1024,
    cache_control={"type": "ephemeral"},
    system="You help customers plan bicycle tours.",
    messages=[
        {"role": "user", "content": "I have four days in May."},
        {"role": "assistant", "content": "How far do you like to ride each day?"},
        {"role": "user", "content": "About 60 km."},
    ],
)
print(response.usage.model_dump_json())
```

**Step 3: delete the helper.** A leftover marker on the last block is harmless only when its TTL (cache lifetime) equals the top-level TTL, in which case automatic caching is a no-op. When the two TTLs differ, the API rejects the request with a 400 error.

**Step 4: watch the usage output.** The first request writes everything to the cache. On the next turn the breakpoint advances by itself: content from the system prompt through "About 60 km." is read from cache, and only the new assistant reply and the new user message are written. Minimum token thresholds still apply to automatic caching, so test with a conversation of realistic length.